**Q: I'm new to Anthropic's Compliance API and I'm trying to delete a document from a Claude project. How do I tell it which document I mean? Do I pass the project too?**

The Delete project document endpoint identifies its target with a single path parameter, `document_id`, which is a string. No project ID appears in the path. The value is the document's tagged ID, meaning an identifier that carries a prefix, such as `claude_proj_doc_abc123`. Put that ID at the end of the URL:

```
DELETE /v1/compliance/apps/projects/documents/claude_proj_doc_abc123
```

Double-check the ID before sending, because this Compliance API call is a hard delete and the project document is removed permanently.